**Copying a finished job's output into the system prompt**

When a slow job finishes, pasting its output into the `system` prompt or a plain user `text` block is a mistake; it should travel in a `tool_result` block. No category of output earns trust: not the initial `"running"` answer, not the outcome sent later, and not what other tools return in the meantime. This is the untrusted-output practice for async tools on the Claude Messages API, and it reduces the chance of prompt injection without ruling it out.